`Get`, `Update` and `Remove` on the Anthropic Go SDK's beta service `client.Beta.Organization.Workspaces.Members` act on one workspace member at /v1/organizations/workspaces/{workspace_id}/members/{user_id}, using GET, POST and DELETE in that order. Their positional string argument is `userID`, not `workspaceID`, and a params struct follows it. `Get` and `Update` return `*anthropic.BetaWorkspaceMember`. `Remove` returns `*anthropic.BetaOrganizationWorkspaceMemberRemoveResponse`.

```go
client.Beta.Organization.Workspaces.Members.Get(ctx context.Context, userID string, query anthropic.BetaOrganizationWorkspaceMemberGetParams) (*anthropic.BetaWorkspaceMember, error)
client.Beta.Organization.Workspaces.Members.Update(ctx context.Context, userID string, params anthropic.BetaOrganizationWorkspaceMemberUpdateParams) (*anthropic.BetaWorkspaceMember, error)
client.Beta.Organization.Workspaces.Members.Remove(ctx context.Context, userID string, body anthropic.BetaOrganizationWorkspaceMemberRemoveParams) (*anthropic.BetaOrganizationWorkspaceMemberRemoveResponse, error)
```